**Which happens first for a new Access Transparency event: showing up on the Activity Feed, or being written to the log?**

The log write comes first. Once your organization's transparency log (beta, Compliance API) exists and while you are enrolled, every `anthropic_access` or `cmek_preserve` event is appended to the log before `GET /v1/compliance/activities` serves it. An event from such a period is therefore not expected to arrive without `transparency_log_leaf_index`, its position in the log.

If a fault stops the feed from obtaining the index, the feed delays the event instead of serving it without one. Nothing is lost: the event is already in the log, and it appears on the feed, index included, once the fault is remediated.